In a salary-negotiation practice simulator, the user's last offer and the simulated manager's counteroffer must survive exactly as written, even when the rest of a long session is condensed.

Threshold compaction (Messages API beta, header `compact-2026-01-12`) can stop after writing its summary, letting the app put those turns back after the `compaction` block. The Python SDK setting is:

```python
context_management = {
    "edits": [
        {
            "type": "compact_20260112",
            "trigger": {"type": "input_tokens", "value": 100000},
            "pause_after_compaction": True,
        }
    ]
}
```

Apps with async tools, whose calls can return several `tool_result` blocks, need two checks at each compaction before dropping messages. One asks whether a call was still running at the block, meaning its latest `tool_result` before the block has `status: "running"`. The other asks whether a kept message holds a `tool_result` for a call made before the kept messages. If either is true, keep the original list, append the response and continue the request.